**What "complete" means in the multisession pattern**

The multisession software development pattern for Claude's memory tool, which carries a project across agent sessions through memory files, defines completion strictly. A feature is marked complete once end-to-end verification has confirmed that it works; having written the code does not qualify. The agent also takes on a single feature at a time. Following this principle keeps the progress log, the file recording what is done and what comes next, accurate from one session to another.